**How do cloud credentials get into the self-hosted Claude Managed Agents server? Can I just hand it AWS or Google Cloud environment variables through the Kubernetes chart?**

Not through the chart. The way a cloud provider's credential reaches the server depends on how you installed it:

* **Docker Compose:** Pass each variable and file that the credential needs to the server.
* **Kubernetes:** The server chart passes no AWS, Google Cloud, or Azure variables. Use your cloud's workload identity instead.

Workload identity here means that the server runs under a service account carrying your cloud's workload identity annotation, which you select with `server.serviceAccountName`. So a variable such as `AWS_ACCESS_KEY_ID` or `GOOGLE_APPLICATION_CREDENTIALS` can be passed on Compose, while the Kubernetes install relies on that service account.